Workflow agents, the agents that a dynamic workflow script starts, have their own concurrency allowance on a self-hosted Claude Managed Agents server. While `scheduler.max_concurrent_turns` keeps its default, each server runs up to 128 of them at once, and these come on top of its 128 other turns. A fully busy server is therefore handling both groups together. Dynamic workflows are in beta and are on by default, so include this added load when you size a server.